**Best at today's cost, best within the limit**

These two results lead a Claude API latency report whenever a lever that costs money, such as fast mode or pre-warming the prompt cache, was measured. The first is the best configuration costing no more than today, and it shows what the changes give with no money added. The second is the best within the user's cost limit. The gap between them is what the extra dollars buy. If one configuration is both, the report says so.